Dmitri builds internal tools for a newsroom, and his error handler searches exception text with regular expressions to guess why a Claude Code run failed. The patterns are brittle and he wants to delete them.

With Python Agent SDK 0.2.140 or later he can. `ResultError`, raised when a run ends with an error result message, carries that message's fields as attributes, so code can branch on the cause without parsing text. The attributes are `subtype`, `errors` (an empty list when the result message reported none), `result`, `api_error_status`, `terminal_reason`, `session_id`, and `data`, which holds the raw result message payload as a dict.

```python
async def main():
    try:
        async for message in query(prompt="Check the style guide rules"):
            print(message)
    except ResultError as e:
        print(e.session_id, e.subtype, e.terminal_reason)
        print(e.api_error_status, e.errors, e.result)
        print(e.data)
```